Halfway through the afternoon, Sofia learns that the feature she asked Claude Code to build has been cancelled. The task is running as a background session, and she wants it halted right away from her shell.

Claude Code's command for stopping a background session is `claude stop <id>`. She passes the session's ID:

```bash
claude stop 7c5dcf5d
```

If her fingers reach for the word she knows from process management, that works too, since Claude Code also accepts `claude kill` for the same command. Stopping is distinct from removing a session from the list, which is the job of `claude rm <id>`. Should the feature come back to life, `claude respawn <id>` can restart a background session that has been stopped.